Anil has finished a Claude Code plugin for drafting property listings and now needs tests for it, but he is staring at an empty folder with no idea which files to create.

`claude plugin eval init [name] [options]` creates an eval suite, a set of test cases, for the plugin in the current directory. It requires Claude Code v2.1.269 or later. Anil should run it from the plugin's root folder, the directory that holds `.claude-plugin/plugin.json` or the skill's `SKILL.md`:

```bash
claude plugin eval init
```

Cases go into the directory given by the manifest's `experimental.evals`, or `evals` if that isn't set. To scaffold the suite somewhere else on purpose, he passes `--eval-dir <dir>` with a directory below the current one.